How much control does a developer want to keep, and how much implementation should be handed to Anthropic? The answer determines which of three paths fits when building with Claude. Ordered from the most control kept to the most work offloaded, the paths are the Messages API, then the Claude Agent SDK, then Claude Managed Agents.